**The lifetime of a tool call on the event stream**

A client of Claude Managed Agents keeps a list of pending tool calls, and it must know every way an entry can leave that list. Anthropic's Python reference custom tool loop (Python 3.11 or later, `anthropic` 2.19.0 or later, beta sessions API) recognizes endings at three levels.

**The call.** Each kind of call has an opening event, a closing event and a field that links them:

| Opens with | Closes with | Matched on |
|---|---|---|
| `agent.custom_tool_use` | `user.custom_tool_result` | `custom_tool_use_id` |
| `agent.tool_use` | `agent.tool_result` | `tool_use_id` |
| `agent.mcp_tool_use` | `agent.mcp_tool_result` | `mcp_tool_use_id` |

**The thread.** A subagent's calls carry a `session_thread_id`. When the server closes such a call, the session stream may report nothing but the thread's status, so a client that waits for a result event can keep a dead call forever. The loop removes the thread's calls on `session.thread_status_terminated`, and on `session.thread_status_idle` unless its `stop_reason.type` is `requires_action`:

```python
def drop_thread(thread_id: str) -> None:
    for call in list(calls.values()):
        if call.session_thread_id == thread_id:
            del calls[call.id]
```

**The turn and the session.** Idle does not always mean finished. The loop sets its `done` flag only for a `session.status_idle` event whose `stop_reason.type` is something other than `requires_action`, and it clears all pending calls at that moment. The flag returns to False on `session.status_running`, `user.message` or `user.define_outcome`, so an earlier finished turn in the history does not end a later one. Pending calls are also cleared on `session.status_terminated` and `session.deleted`.

Send the `user.message` before starting the loop, because the loop ends at once if the last turn in the history is already over.